Real over-buying happens when stock already on its way is left out of the data and the same goods get ordered twice. To prevent that, missing units-on-order figures are pursued with the owner by Claude under the inventory-planner skill in Anthropic's Small Business plugin. A related question, whether an order can still arrive in time, depends on each vendor's lead time. That skill requests an absent lead time a single time for each vendor and retains it.